The `transparency_log_leaf_index` key on a Compliance API Activity Feed event points to the event's leaf, its entry in the Access Transparency transparency log (beta). When the event has no leaf, the key is absent from the event; it is not sent as `null`. Even so, a robust verifier treats an absent key and a `null` value the same way.